Setting up a Slack channel with the Claude Tag API happens in two steps, and the request can get through the first, setting the channel up, yet fail at the second, applying the settings. The API, a beta available only to Claude Enterprise organizations, reports that outcome with a `400`, a `404`, or a `409`. The matching codes are `slack_channel_set_up_settings_refused`, `slack_channel_set_up_environment_not_found`, and `slack_channel_set_up_settings_conflict`, which together are the channel setup errors.